**Where the age behind Claude's mobile age check is managed**

*Question:* I got the under-18 block in the Claude mobile app and figured the wrong age must be stored somewhere in my Claude account. Where is that information really managed?

*Answer:* Look to your Google account or Apple Account, which is where your age information is managed. The Play Store or App Store identifies you as under 18 based on your account information, and Claude uses what the store shares to enforce its minimum age of 18. Anthropic cannot access or change app store account information. If the age is incorrect, you need to contact the appropriate support team for your device.